Assumed correlation is a pitfall that `/claude-api hillclimb` checks for when it examines the eval of a Claude-powered app. It arises when the eval scores a behavior that the developer believes tracks the goal instead of scoring the goal itself. Since hill-climbing changes the app round after round to move whatever number the eval prints, the eval should measure the outcome that the developer really wants improved.